# How to read a resource from an MCP client

These steps apply to the Model Context Protocol (MCP), version 2026-07-28. An MCP client asks a server for one specific resource by sending a JSON-RPC request that the schema calls `ReadResourceRequest`.

1. **Build the envelope.** Set `jsonrpc` to `"2.0"`, give the request an `id`, and set `method` to `"resources/read"`. The `params` object is required, and its type is `ReadResourceRequestParams`.
2. **Add `_meta`.** This field is a `RequestMetaObject`, and it is one of the two required parameters. In the request below it carries the protocol version, the client's name and version, and the client's capabilities.
3. **Add `uri`.** The second required parameter is a string that identifies the resource. Any protocol is allowed in it, and the server decides how to interpret the value, so `file://` is only one possibility.
4. **Treat the other two parameters as optional.** They are `inputResponses`, of type `InputResponses`, and `requestState`, a string. A request is complete without them.

The finished message for a Rust source file looks like this:

```json
{
  "jsonrpc": "2.0",
  "id": "read-resource-example",
  "method": "resources/read",
  "params": {
    "_meta": {
      "io.modelcontextprotocol/protocolVersion": "2026-07-28",
      "io.modelcontextprotocol/clientInfo": {
        "name": "ExampleClient",
        "version": "1.0.0"
      },
      "io.modelcontextprotocol/clientCapabilities": {}
    },
    "uri": "file:///project/src/main.rs"
  }
}
```

All three keys inside `_meta` begin with the prefix `io.modelcontextprotocol/`, and the capabilities value here is an empty object. The `uri` sits beside `_meta` directly under `params`, not inside it.